**Decision guide: does the Clerk plugin for Claude fit your project?**

The Clerk plugin, listed at claude.com/marketplace/plugins/clerk, is meant for adding Clerk authentication to an app directly through Claude. Its tagline, "Add authentication, organizations, and billing," names its three broad areas. The questions below match a project's needs against what the marketplace listing claims.

**Are you selling to businesses that each need their own space in your app?** The listing says the plugin helps build multi-tenant B2B apps with organizations and role-based access. B2B means business-to-business, and a multi-tenant app serves many customer groups from one product. Organizations group users together, and role-based access decides what each user may do according to an assigned role.

**Do you plan to admit users gradually?** Configuring waitlists and early access flows is among the tasks that the listing describes.

**Will the app charge its customers?** Implementing billing is also covered, per the listing.

**Which framework does the app use?** The listing says the plugin supplies framework-specific examples for Next.js, React, Expo and more. Those three are the frameworks it names, so a team working in another one should check whether examples exist for it.

**How do you want to ask for help?** The examples come through natural language prompts, meaning requests written to Claude in ordinary sentences.

A project that uses Clerk and answers yes to any of the first three questions falls within the uses that the listing describes.